The Claude apps gateway container image is something each organization builds itself, around the native `claude` binary from the standard Claude Code release. The first step is downloading the Linux build for the image's architecture from a pinned release:

```
https://downloads.claude.ai/claude-code-releases/<version>/<build>/claude
```

`<version>` takes a release number from the changelog, such as `2.1.309`. `<build>` takes `linux-x64` or `linux-arm64`, and a musl-based image appends `-musl` to that value.